# Decision guide: what to settle before your paid Claude plan ends

Some tasks are best done while a cancelled Claude Pro, Max, or Ultra plan is still active. Which ones apply depends on the features you use and on whether you expect to return.

**Do you use Personal Finance in Claude?**

You lose the ability to open it once the paid plan is over. Your banks do not disconnect on their own, and each stays linked until you unlink it. If you don't plan to come back, unlink your banks before the plan ends.

**Do you use Claude Duet?**

It also becomes unavailable when the paid plan ends, and any scheduled tasks are put on hold. Anthropic keeps your Claude Duet data.

- If you expect to resubscribe, leave the data alone and it will be there when you return.
- If you would rather Anthropic not keep it, delete it before the plan's last day passes.

**Do you have limit resets left?**

Use them before the plan ends, whether or not you intend to come back. Anthropic can't promise that they will be available after you resubscribe.

**Was the plan a gift?**

Cancelling a gifted plan does not cut it short. You keep it until the gift's end date, and your account then moves to the Free plan. If you resubscribe before that date, the gift ends on the same date anyway, and the paid plan you held before the gift will not restart.